One object per conversation, neither one per turn nor one shared by all users, is the rule for fallback state when the Anthropic PHP SDK retries refused Claude beta messages calls through `RefusalFallbackMiddleware`. A support chat backend might keep the objects keyed by conversation:

```php
$states[$chatId] ??= new \Anthropic\Lib\Middleware\BetaFallbackState();

$message = $client->beta->messages->create(
    model: 'claude-fable-5-2',
    maxTokens: 16000,
    messages: $messages,
    requestOptions: ['fallbackState' => $states[$chatId]],
);
```

This setup is for providers that lack server-side fallback support, apart from `MantleClient` and `Foundry\Client`. The class is `BetaFallbackState`, and its option key is `fallbackState`.